**Code review: a new script that rotates an MCP tunnel token**

A pull request adds this call to a brand-new service that manages MCP tunnels:

```bash
curl https://api.anthropic.com/v1/organizations/tunnels/$TUNNEL_ID/rotate_token \
    -X POST \
    -H 'anthropic-version: 2026-10-21' \
    -H 'anthropic-beta: mcp-tunnels-2026-05-19' \
    -H "Authorization: Bearer $ANTHROPIC_API_KEY"
```

**Blocking: the endpoint is deprecated.** The command is well formed for the Claude Admin API's Rotate Tunnel Token endpoint, with the POST method, the version header, the beta header and the bearer authorization all in their expected shape. The endpoint itself will be removed after a migration window. Because this service is a new integration, it should target `/v1/tunnels` on the Claude API, with the header `anthropic-beta: mcp-tunnels-2026-06-22` and a WIF token that carries the `workspace:manage_tunnels` scope.

The next two comments describe the Admin API endpoint as called above. They also apply to the team's older scripts that still use it during the migration window.

**Suggestion: say why the token was rotated.** The request sends no body, which is valid. The endpoint does accept an optional `reason` body parameter, a free-text string or null with a maximum length of 1024. The text is recorded for audit and gives operational context to the rotation. If the script builds the reason from longer input, keep it within that limit.

**Suggestion: surface the error code.** The script ignores failures. Besides the general HTTP errors, this endpoint can respond with HTTP status 403 and the code `sandbox_egress_restricted`. The code is the value of `error.details.error_code` in the response body, so log that field when the call fails.